**I'm new to this. We keep our Claude Tag channel configuration in Git. Can I commit the API key next to it so my teammates can run the setup script too?**

Don't commit it, and don't pass it around to teammates either. The beta Claude Tag API, which configures Claude's settings for Slack channels and workspaces in Claude Enterprise organizations, uses an Enterprise Admin API key. Such a key belongs to the organization and stays valid even after the person who created it has left. Version control suits the configuration, not the key. Supply the key through the `ANTHROPIC_API_KEY` environment variable, so your Python SDK code contains no secret:

```python
client = anthropic.Anthropic()

workspaces = client.beta.organization.claude_tag.slack_workspaces.list()
```